Local file access is enough to run intake, draft, client letter, research-start, deadlines, semester handoff and supervisor review, the core features for a law school clinic. Connectors add to that base: Clio for case management, and Google Drive, SharePoint or Box for document storage. Where a connector is missing, the feature that depends on it drops to a manual alternative and does not fail silently. This describes the `legal-clinic` plugin in Anthropic's anthropics/claude-for-legal GitHub repository, whose `cold-start-interview` skill checks the connectors during setup.